**How do extra beta header values work on `anthropic_beta_environment`, and what do I do when the API rejects one I set earlier?**

The optional `betas` argument of `anthropic_beta_environment`, a resource of the Anthropic Terraform provider, is a list of strings to send in the `anthropic-beta` header. Your values are additions: `managed-agents-2026-04-01` is always sent, and the values in the provider's own `betas` setting are sent as well. Changing only this list updates the resource in place.

If the API stops accepting one of the values, correct the list in your configuration and then run:

```shell
terraform apply -refresh=false
```